**What does a PreModelSwitch hook in Claude Code get told about the old and new model? I want to log switches.**

A PreModelSwitch hook runs before Claude Code (v2.1.251 or later) applies a model switch that you or a client requested. Along with the common input fields every hook receives, its JSON input names the models three ways. `from_model` holds the ID of the model being left. `to_model` holds the ID of the target, and the hook's matcher is compared against that model's canonical name. `requested_model` records what the request actually named, which can be an alias like `opus`, a full model ID, or `null` if the default model was requested.

Typing `/model opus` in a session running Sonnet 5 produces these values:

```json
{
  "from_model": "claude-sonnet-5",
  "to_model": "claude-opus-5",
  "requested_model": "opus"
}
```